**Worked example: two faults in an Android virtual-agent build**

Suppose a developer is debugging an Android app whose Zoom virtual-agent integration runs in a WebView, and two symptoms appear. A campaign that works on web does not work on mobile, and a JavaScript bridge callback never fires. Both symptoms are listed in the Android troubleshooting page of the virtual-agent skill in the partner-built Zoom plugin, which sits in Anthropic's knowledge-work-plugins GitHub repository at this path:

```
partner-built/zoom-plugin/skills/virtual-agent/android/troubleshooting/common-issues.md
```

That file has four entries. The two that do not apply in this example deal with links opening in the wrong context and with the deprecated `openURL` path.

*The campaign.* The matching entry is headed "Campaign Works on Web but Not Mobile", and it gives two things to verify. The developer first looks at the campaign's targeting and confirms that mobile is included. Next comes the pairing of API key and environment, which the page abbreviates as "API key/env pair": the WebView build should be using the same pair.

*The callback.* Under "Bridge Callback Never Fires", the developer begins with ordering. Injection of the JS bridge should run once two conditions both hold, namely that the page has loaded and that the SDK is ready. The developer then compares names, setting those used with `addJavascriptInterface` beside those of the injected handlers and correcting any that differ.